**Q: A colleague told me that once a customer installs their own modified build on our device, the GPL v3 still makes us support and update it. Is that so?**

Your colleague is mistaken. The GNU GPL v3.0, reproduced for FFmpeg 7.0.2 in the anthropics/skills file THIRD_PARTY_NOTICES.md, says the duty to provide Installation Information (what is needed to install and run modified versions in a User Product, such as a consumer product) does not include continuing support service, warranty or updates for a work the recipient has modified or installed, or for the User Product it is in. Access to a network may also be denied when the modification itself materially and adversely affects the network's operation or violates the rules and protocols for communication across it.